**Q: Two edge cases I'm worried about with Managed Agents previews: the client connects halfway through a reply, or the model request errors out. How does the road trip planner quickstart deal with those?**

When the client attaches mid-generation, it receives deltas for a preview whose opening it never saw. The road trip planner drops those deltas, and the buffered event from the session's event log later delivers the entire message.

An errored model request is different, because it never produces its buffered event. Normally that buffered event is what retires the snapshot, the partial `agent.message` built from streaming previews. With none coming, the request's terminal `span.model_request_end` event drops the snapshot instead.